`AwsRegion` in C# and `AWSRegion` in Go set the region of an SDK client for Claude in Amazon Bedrock (`bedrock-mantle`). In C#, the client class comes from `Anthropic.Bedrock`, and requests go through `client.Messages.Create(...)`:

```csharp
using Anthropic.Bedrock;

var client = new AnthropicBedrockMantleClient(new() { AwsRegion = "us-east-1" });
```

In Go, the field belongs to `bedrock.MantleClientConfig`, and requests go through `client.Messages.New(...)`:

```go
client, err := bedrock.NewMantleClient(
	context.Background(),
	bedrock.MantleClientConfig{AWSRegion: "us-east-1"},
)
```